**Q: New to schema design. Some product listings have a color and some don't. For Claude Haiku 5.5 structured outputs, optional field or nullable field?**

Prefer required and nullable. Claude Haiku 5.5, like Claude Mythos Preview and other models numbered 5.5 or lower, can skip an optional property listed before a required one and lose a value that your input contained. Marking every property as required and allowing `null` for possibly missing data prevents that:

```json
{
  "type": "object",
  "properties": {
    "title": { "type": "string" },
    "color": { "type": ["string", "null"] }
  },
  "required": ["title", "color"],
  "additionalProperties": false
}
```

Nullable fields have a cost: each one counts toward the limit of 16 parameters with union types per request. If you leave some properties optional instead, place them after the required ones in the schema.